Before a git request from Anthropic's cloud sandbox reaches GitHub, two things are checked: the custom-built scoped credential that the sandbox's git client presents, and the contents of the interaction, such as whether a push targets only the configured branch. After verification, the right authentication token is added and the request is sent on. All git traffic follows this path, which Anthropic described in October 2025 as the custom proxy service of Claude Code on the web.